Every so often, a birdwatching log bounces its members through Claude's login pages merely to obtain a newer ID token. The developer would like to get that token without the detour.

Sign in with Claude, a beta service that might not suit production use, offers a refresh token for this purpose. A refresh gives the app a new ID token without sending the user back to Claude. The app gets the refresh token by turning on **Offline access** on its **Permissions** tab and adding `offline_access` to `scope` in the authorization request. The token response then includes a `refresh_token`.

The token isn't independent of the user's relationship with the app. It belongs to a sign-in connection, and either side can end that connection: the developer of the birdwatching log or the member who signed in.